**`person_actor`, `role_actor` and `root_user_actor` in `anthropic_beta_bedrock_memory_store`**

`person_actor`, `role_actor` and `root_user_actor` are nested under `created_by`, which describes the creator of an Amazon Bedrock memory store (a named container for agent memories) in the `anthropic_beta_bedrock_memory_store` data source of the public beta Anthropic Terraform provider. `person_actor` has `issuer`, the person's identity provider, and `subject`, the person's subject at that provider. `role_actor` has `arn`, the IAM role's ARN, and `role_id`, its unique ID. `root_user_actor` has only `arn`, the root user's ARN.

```
created_by.person_actor
  issuer  (String)
  subject (String)
created_by.role_actor
  arn     (String)
  role_id (String)
created_by.root_user_actor
  arn     (String)
```